An agent has reported that a download failed, and the QA tester who ran the session wants to see which connections were let through and which were refused. All she has is the session ID.

That is enough in the NVIDIA OpenShell demo for Claude Managed Agents in anthropics/claude-quickstarts. The host script `on-work.sh` names each sandbox after the last 15 characters of its session ID and labels it with the whole ID. With the ID in `$session`, she finds the sandbox by its label and then filters its log:

```sh
sandbox=$(openshell sandbox list --selector "session=$session" --names)
openshell logs "$sandbox" --source sandbox -n 500 | grep -E 'ALLOWED|DENIED' | grep -v SSH:
```

The first command stores the sandbox's name. The second prints OpenShell's network decisions, keeping lines marked `ALLOWED` or `DENIED` and dropping those that contain `SSH:`.